**No substitute `ssh` once Claude Desktop has a pinned client**

SSH connections in Claude Desktop fail, with no other `ssh` program tried instead, when the pinned `ssh` is absent, or when a Mac or Linux device is unable to run it. A Windows device differs in a single case: a pinned program that is present but won't start leaves room for the built-in SSH client to connect. To diagnose such failures, check the path stored in `sshClientPath`, the setting in Claude Desktop 1.46388.1 or later that does the pinning.